Lowering the effort level made a hotel review summarizer on the Claude API finish noticeably sooner, and Marta is ready to ship it. A colleague reads a few summaries and suspects some complaints are now missing.

A latency change like this can alter the model's answers, so it is judged against a quality bar as well as a stopwatch. The bar comes from the project's eval, a scored set of test tasks. By default, the change is kept only if it scores no worse than today's setup, allowing for normal run-to-run noise. If Marta decides some quality loss is acceptable, the bar becomes a floor: a number she picks herself or, if she gives none, the eval's passing score. The faster variant's score and time are then reported beside today's so she can choose. Without an eval, the change remains a proposal and its timings are labeled "quality not checked".